**Q: I set `backgroundColor` on a `Text` in my Claude Code mod expecting a full-width bar, but only the words got highlighted. Also, what does `dimColor` look like?**

What you saw is the normal behavior. On the `Text` element, `backgroundColor` fills only as wide as the text, so the color stops where the string ends instead of spanning the pane. As for `dimColor`, setting it to `true` draws the text in gray.

```javascript
Text({ backgroundColor: 'blue', children: ['Short'] })
Text({ dimColor: true, children: ['dimColor'] })
```

The first call produces a blue fill behind the word `Short` only. The second prints `dimColor` in gray. Both are style props passed alongside `children`, which holds the string to draw.